**A client company has 40 analysts using our Claude-based app. Do we need 40 user profiles to tell them apart?**

One profile is correct, because a user profile stands for the company as a whole. When a request comes from one person you can identify, you can optionally add `metadata.user_id` to the Messages request. In the Anthropic Python SDK:

```python
client = anthropic.Anthropic()

# profile_id is the company's uprof_ ID from your customer record
message = client.messages.create(
    model="claude-opus-5-6",
    max_tokens=1024,
    messages=[{"role": "user", "content": "Hello, Claude"}],
    user_profile_id=profile_id,
    metadata={"user_id": "analyst-17"},
)
```

Note which `metadata` this is: the object on the request itself. The user profile has its own `metadata` field, which is separate and isn't where the person's identifier goes.